Code that parses a Claude API telemetry destination should expect objects, not bare strings, for its status and workspace coverage. In the example response from `GET /v1/organizations/telemetry_destinations/{destination_id}`, `{"type": "enabled"}` is the value of `state`, and `{"type": "all"}` is the value of `workspaces`. A list of strings also appears, under `header_names`. The endpoint returning these fields is Retrieve a Telemetry Destination.